# Briefing: hard limits left with the model in the support-desk example

The support-desk example in the anthropics/single-agent-loop-kit repository starts from `app/`, a deliberately flawed router-plus-six-subagents system for the made-up company Tamberwick Home. Its answer key points to several hard limits, rules that must always hold, which the starting system leaves to the model or does not have at all.

**Return policy.** The `returns` subagent, a four-step procedure plus a policy over three API calls, states its 30-day and final-sale limits only in prompt text. `Backend.create_return` enforces neither. The verdict for `returns` is `fold`; it also reads little and has a persona at odds with the brand voice.

**Address privacy.** The `account` subagent is a three-line prompt over three API calls with one rule: never print the full address. The key says this rule belongs in the tool. With no procedure worth a skill, `account` folds into tools alone.

**Customer identity.** The `app/` tools accept whatever customer or order id the model passes. Nothing ties a conversation to the signed-in customer, so `account` reads and changes any account named in the chat, and any order number works for anyone. The key places this limit in the harness, like the return policy. The `single_loop/` version takes the customer from the session, gives no tool a customer id to fill in, and checks each order, tracking id and serial number against that customer in `single_loop/customer.py`.

**Writes.** In the starting system nothing asks before a write. `single_loop/` routes every write through one write gate, including those of the claims specialist. The eval lets all of them through because it has no customer to ask.